One kernel flaw can be enough for an agent to gain control of a Kubernetes node and all of its pods, if the agent's commands share that node's kernel. Anthropic therefore recommends that self-hosted Claude Managed Agents deployments use a sandboxed runtime, either gVisor or Kata. When the nodes support neither runtime, one option remains: sandboxes can run as ordinary containers under the standard container runtime, `runc`, which carries that shared-kernel risk.